File type support in Claude Managed Agents (beta) has no format restriction: the agent can work with any file type mounted in its session's sandbox. Text formats such as source code, data files and documents qualify, and so do binary files, whose contents are not plain text. The agent can process binary files with appropriate tools. Commonly named extensions such as `.json`, `.txt` and `.rs` are examples and do not mark a limit.